**`claudeMdExcludes` and where it is needed**

The `claudeMdExcludes` setting in Claude Code excludes CLAUDE.md files for packages you never work in. It is unnecessary when a session starts from a package directory like `packages/api/`: that session loads the root CLAUDE.md and `packages/api/CLAUDE.md`, and sibling packages' files are already out of scope. If you also start sessions from the repository root, add the setting to the root's `.claude/settings.local.json`.